The base rates for Claude Sonnet 5.6 are $2 for every million input tokens and $10 for every million output tokens, so an output token costs five times as much as an input token. Requests sent through the Batch API receive a 50% discount, and the discount covers both directions. That works out to $1 per million input tokens and $5 per million output tokens.